Check the `type` before reading anything else from an actor or a label, because it is the one field guaranteed on kinds that your AI security server doesn't know yet. An unfamiliar kind should be ignored and should not cause a rejection. So far every actor that Anthropic sends is `"user"`, but Inference hooks (a Claude Enterprise-only feature) define `actor` as a union discriminated on `type`, so new `actor.type` values can appear.